**Delete Invite (Anthropic beta organization API)**

Delete Invite is the operation in Anthropic's beta organization API that deletes a pending invite to join an organization. It uses the HTTP method `DELETE`, and the invite to remove is identified by the `{invite_id}` segment of the path. Get Invite uses the same path with the `GET` method to retrieve an invite by ID.

```
DELETE /v1/organizations/invites/{invite_id}
```